A lab-scheduling agent in Python needs a restartable record of its conversation with Claude, because its streaming tool runner (`client.beta.messages.tool_runner(...)` with `stream=True`, in the Anthropic SDK's beta namespace) cannot be iterated twice. The developer's first draft collects tool results before looking at how the turn ended.

The order is fixed for each yielded stream: take the final message, append it as the assistant turn, check `stop_reason`, and only then consider tool results.

```python
for stream in runner:
    message = stream.get_final_message()
    history.append({"role": "assistant", "content": message.content})
    if message.stop_reason not in ("tool_use", "pause_turn"):
        break
    result = runner.generate_tool_call_response()
    if result is not None:
        history.append(result)
```

`generate_tool_call_response()` gives the matching `tool_result` user turn and executes the tools, which is why the check comes first. A paused turn has no tool result, so the `None` test keeps it out of the history.